A telescope-scheduling tool for amateur astronomers uses Claude Models on Google Cloud (Anthropic managed). Its maintainer borrows a friend's script that fetches throughput ceilings from `https://api.anthropic.com` with an Admin API key, and wonders what must change.

The Rate Limits API can be called on Claude Models on Google Cloud (Anthropic managed), with two differences from the friend's setup.

First, the destination and the authentication change. Requests use the platform's own base URL and credentials in place of `https://api.anthropic.com` and an Admin API key.

Second, the endpoints available to call there are those that read limits. The Rate Limits API also has the ability to set and clear a workspace's limits, so the maintainer should keep only the reading part of the borrowed script, such as the call that lists organization-level limits.